**Q: My understanding is that the `child_page` block in Notion is only a marker, and that real sub-pages come from the pages endpoint. Correct?**

That is correct, and child databases work the same way. According to the Notion API reference in the notion-api skill of Anthropic's claude-tag-plugins repository, `child_page` and `child_database` are read-only marker blocks whose payload is `{title}`. To create a child page, call `POST /pages` with a `page_id` parent, which names the page it sits under:

```json
{"type": "page_id", "page_id": "..."}
```

To create a child database, call `POST /databases`. Its body has the form `{parent:{page_id}, title, initial_data_source:{properties}}`, and `properties` must include exactly one `title` type.